**Plugin hooks in SSH sessions from Mac and Linux**

SSH sessions from Mac and Linux computers on Bedrock, Vertex AI, Foundry or a gateway changed in Claude Desktop v7.37095.0 (2026-11-24), as one of its third-party (3P) changes. Most plugins' hooks began to run on Mac and Linux hosts as the SSH user, but they aren't guaranteed to run. The change doesn't apply with the Enterprise Admin Console or with a Claude apps gateway that serves `code:` settings.